**Reply to a colleague: long answers fail on our `bedrock-invoke` setup**

You wrote that agents on our self-hosted Claude Managed Agents server answer quick questions fine but fail when a reply runs long, and you asked whether to rotate the model gateway's credential.

I wouldn't start there. A bad address, a bad credential, a partly refused request and refused streamed calls are the things to suspect when *every* turn fails. Our short turns succeed, so we have the other symptom. For failures limited to long replies, the likely cause is gateway buffering if replies stream, or read timeouts that are too short if they don't.

We use the `gateway` provider with the `bedrock-invoke` format. For that format, and for `vertex-raw-predict` too, the provider's `streaming` setting is off by default. Please confirm that nobody has turned `inference.gateway.streaming` on. If it's still off, buffering isn't the lead to follow, and timeouts are.

Here is what I'd do:

1. Look up our server's `limits.model_call_timeout`. It's 20 minutes unless we changed it.
2. Raise the gateway's read timeout to match that value.
3. Do the same on the gateway's proxies. They need the longer read timeout as much as the gateway does.

If it turns out that streaming was enabled, the plan changes. We would then turn off buffering in the gateway, and disable streaming only if buffering can't be turned off.